**Reviewing a PR that updates our Claude Managed Agents agent with `"model": {"id": "claude-opus-5-6", "effort": "xhigh"}`. The agent is currently pinned to `"us"`. Anything to flag?**

Yes: that update drops the pin. A `model` object sent to `POST /v1/agents/{id}` replaces the fields of the stored object, and `effort` is the sole exception to that rule. The pin lives in `inference_geo`, nested inside `model`, and it sets the geography that serves the agent's model requests. Supplying `model` without it clears it.

Ask the author to restate the pin:

```json
{
  "model": {
    "id": "claude-opus-5-6",
    "effort": "xhigh",
    "inference_geo": "us"
  }
}
```

With the pin unset, each model request follows the workspace's default inference geo at the time it is served. Updates that omit `model` entirely leave the pin in place.